To deliver events to a Claude Managed Agents session on Amazon Bedrock, a client issues `POST /anthropic/v1/sessions/{session_id}/events`, the Send Events operation. Reading those events back as a list uses the same path with `GET`, and that call is List Events. Following them as a stream takes `GET /anthropic/v1/sessions/{session_id}/events/stream`, which the API names Stream Events.